A Claude Code session on another vendor's model can begin failing turn after turn once it fills up, if that model's context window is smaller than Claude Code assumes, and the failures can continue until `/clear`. This risk came with version 2.1.323 (November 12, 2026), when unrecognized model IDs started being treated as having a 1M window instead of 200K. To compact sooner, use `/autocompact`. To hold the assumption at 200K, start Claude Code with an environment variable while there is still room in the session:

```bash
CLAUDE_CODE_DISABLE_1M_CONTEXT=1 claude
```